Marcus handles IT for a law school and has been asked where the clinic's deadline tracker gets its settings and where it stores the dates students enter.

The `/deadlines` skill in the legal-clinic plugin of Anthropic's claude-for-legal repository uses two files:

```
~/.claude/plugins/config/claude-for-legal/legal-clinic/CLAUDE.md
~/.claude/plugins/config/claude-for-legal/legal-clinic/deadlines.yaml
```

The first, `CLAUDE.md`, holds the clinic's configuration. From it the skill reads the jurisdiction, the practice areas, the deadline warning days (by default 14, 7, 3 and 1) and the supervising attorneys. The second, `deadlines.yaml`, is the ledger of deadlines itself: `--add` writes new entries there, and `--report` reads from it. If Marcus needs to check which jurisdiction or warning cadence the skill is working from, he looks in `CLAUDE.md`; to see the deadlines on record, he opens `deadlines.yaml`.